**Requesting 16 kHz mono PCM in 20 ms chunks from Zoom RTMS**

A recording of Zoom audio as L16 PCM at 16 kHz, in mono, from the mixed stream, delivered in 20 ms chunks, is requested mostly with codes rather than literal values. The codec, sample rate, channel and data option are each set to `1`, so `sampleRate: 1` means 16 kHz, while `duration` carries the chunk length of 20 milliseconds. These settings are passed to `client.setAudioParams` by the gap-filling audio recording example in the RTMS skill of the partner-built Zoom plugin, which uses the `@zoom/rtms` package.

```javascript
client.setAudioParams({ codec: 1, sampleRate: 1, channel: 1, dataOpt: 1, duration: 20 });
```